Writers on a screenplay platform pick their model from a dropdown of Opus, Sonnet and Haiku versions. The developer is adding a "keep going" behavior for drafts that pause, and wants it switched on only for entries that can handle it.

The behavior maps to Resumable Messages, a beta feature (header `resumption-2026-10-08`) that resumes a paused turn. In those three families, eight model IDs are supported:

- Opus: `claude-opus-5-6`, `claude-opus-5-5`, `claude-opus-5`, `claude-opus-4-8`
- Sonnet: `claude-sonnet-5-6`, `claude-sonnet-5-5`, `claude-sonnet-5`
- Haiku: `claude-haiku-5-5`

An allowlist of these exact IDs works better than a check on the family name, since `claude-haiku-5-5` is the sole Haiku entry and `claude-opus-4-8` is the only one with a 4 version number. If the dropdown later gains Fable or Mythos models, six of those support the feature as well.